Does your AI security server have to read the file itself to reach a verdict? If so, Inference hooks for Claude Enterprise can include the entire file in each file frame (the beta verdict request for a file) wherever the upload route is able to send it, and parts hidden in the app can come along. The server must take request bodies up to 64 MiB, or **Largest file size (MB)** must be reduced until frames fit. The switch is **Send file content**, which starts off and requires **Check files** to be on.